**What `failed` must not represent in the MCP Tasks Extension**

The `failed` status is limited to protocol-level faults in SEP-2663, the MCP Tasks Extension proposal created 2026-04-27, where a task is a pollable handle for an asynchronous tool call. It MUST NOT represent non-JSON-RPC errors, such as a tool result that finished with `isError: true`. An error inside a protocol method's result MUST instead use the `completed` status, with its details in the `result` field. This maintains a strong separation between protocol-level faults and other faults. The SEP is a Final, historical record, and the current specification is authoritative.